**Q: Getting 404 on `POST /v1/organizations/webhooks/{webhook_endpoint_id}` in the Claude API. The ID is right. I send auth, content type and `anthropic-version`. What's missing?**

The beta header. Every request that updates an organization webhook endpoint has to carry it:

```bash
-H 'anthropic-beta: webhooks-2026-10-07'
```

Without this header the Claude API answers `404`, exactly as it would if the API did not exist, so the failure is easy to mistake for a wrong URL or ID.

If you add the header and still see `404`, the feature may not be on for you. Anthropic turns organization webhook endpoints on for each organization, and requests return `404` until that happens. The beta is also unavailable to organizations with HIPAA readiness enabled.